When a staging workspace needs its own rate limit on one group of Claude models, or needs an earlier override removed, the change can be made with a single API call per rate limit group. One exception applies: on Claude Platform on AWS, workspace rate limits can't be set. Otherwise, authenticate with Admin API credentials, put the workspace ID and the group's rate limit ID in the path, and send the Rate Limits API a `POST` at `/v1/organizations/workspaces/{workspace_id}/rate_limits/{rate_limit_id}`.